To compare three possible valuation outcomes, Anthropic's Market Researcher agent plugin gives each one a row, labelled Bull, Base or Bear. Every case receives a percentage probability (XX%) and a dollar valuation in billions ($XXB). The assumptions behind it fill the last column, whose placeholder, "[Specific, quantified]", sets the standard they should meet. This three-row format is the Scenario Analysis Table, found in `references/schemas.md` of the competitive-analysis skill in the anthropics/financial-services repository on GitHub.